**Q: We entered our OAuth client in the developer portal, so I figured every Claude app, Claude Code included, now signs in with it. Is that right?**

Not for Claude Code. With Anthropic-held client credentials (`oauth_anthropic_creds`), the client you create for your connector is shared by claude.ai on the web, Claude Desktop, Claude mobile and Cowork. Its registered redirect URI is `https://claude.ai/api/mcp/auth_callback`.

Claude Code leaves that client unused. It identifies itself with its own Client ID Metadata Document (CIMD) and completes sign-in through a loopback redirect. If you want your remote MCP server to work in Claude Code, plan for that flow separately: the loopback redirect needs a port-agnostic match for `localhost` as well as `127.0.0.1`.